**What Google Cloud evidence goes into an escalation for a failing Claude Tag federated identity?**

Include the audit log entry. For a Google Cloud identity connected through Claude Tag's federated agent access, that is the record your Anthropic account team asks for once the troubleshooting checks haven't resolved the problem.

In Cloud Audit Logs, the Security Token Service API entry covers the token exchange, and the IAM Service Account Credentials API entry covers impersonation if you named a service account. Both are Data Access audit logs, which Google keeps off by default. A refusal by a VPC Service Controls perimeter is in the Policy Denied audit log instead. Google doesn't log every refused exchange, so an entry may be missing. Also send the organization name, channel, time with time zone, and Claude's error text, but never a token.